Disabling a tool for one conversation carries no risk of rewriting the agent definition that other sessions are built from in the Claude Managed Agents beta. Mid-session edits to tools or MCP servers are confined to the session that receives them: they are not propagated to the agent object, and the agent's version stays where it was. This is how `sessions.update()` treats `tools` and `mcp_servers`. It works as a session-local override and can be applied only while the session is `idle`.